On her second day at a property management company, Elena notices Claude in Slack and wants help wording a tenant letter. She hasn't connected a Claude account and assumes she can't use it.

Claude Tag lets a workspace member without a connected account use a one-to-one DM for a limited time, billed to the organization's usage balance. That time runs once per member and starts with her first DM that Claude answers on the organization's bill. It lasts 7 days and ends sooner at 50 sessions or $50 of usage (or the **Default spend limit** when lower).

Conditions apply: the workspace is paired to the organization, Claude is on for it, **Allow direct messages** is on, the toggle restricting who can use Claude is off, and Elena is a full member. Her channel use bills the organization the same way, and the same restriction toggle governs both.